**Chat and session tags compared with project tags, in dollars**

Chat and session tags raise a tag value's total by the tagged work done outside claude.ai projects. Take `cost_code` set to `CC-4410` on both a project and a separate chat:

| Item | Cost |
| --- | --- |
| Project | $200 USD |
| Chat outside the project | $50 USD |

With chat and session tags, the Usage and Cost Analytics API reports $250 USD for `CC-4410`. A report by project tag gives `CC-4410` $200 USD and shows the remainder with no value. Reports that include chat and session tags are in beta for eligible Claude Enterprise organizations.